Sett, using Claude with Opus 4.5 as its core model, halved the refinement its agentic system needs to bring AI output up to production-ready quality, according to Anthropic's case study. People remain part of the process: Sett's system still requires a human in the loop to QA and polish the playable ads for maximum production quality, though Claude's higher-quality output leaves far less to refine.